**I'm new to the Claude API. I have a text file on my server and want to upload it from PHP. What does that code look like?**

Use the Files API, which is out of beta and is available as `$client->files` with no beta header in Anthropic PHP SDK 0.43.0 or later. Import the `FileParam` class, open the file, and wrap the handle:

```php
use Anthropic\Core\FileParam;

$file = $client->files->upload(
    file: FileParam::fromResource(fopen('upload_me.txt', 'r'), contentType: 'text/plain'),
);
```

`fopen('upload_me.txt', 'r')` opens the file for reading. `FileParam::fromResource()` turns that handle into a value the `file:` argument accepts, and `contentType: 'text/plain'` describes the contents. The call returns an object whose `$file->id` is the identifier you use to reference the file in a message.